More than five times the computing power used to train its current generation of leading AI models: that was the capacity Anthropic projected on December 3, 2024 for a cluster it was building in collaboration with AWS. The comparison was made in exaflops, and the baseline was the generation of models current on that date. The cluster in question, an EC2 UltraCluster of Trn2 UltraServers holding hundreds of thousands of Trainium2 chips, is Project Rainier.